# Runbook: Thinking Errors After a Database Migration

Use this runbook when a service that calls the Claude API moves its conversation storage and then sees `thinking` blocks dropped or requests rejected. Preserved thinking requires that replayed blocks, and the conversation ahead of them, match what was originally exchanged. Capture two consecutive requests from one failing conversation and diff them.

**Step 1. Is the error a 400 containing "cannot be modified"?** That is `thinking_modified`, an error separate from the prefix diagnoses. The text of a replayed thinking block no longer equals what the API returned. Check whether the new store truncates, summarizes or re-wraps it, and restore byte-for-byte storage.

**Step 2. Does the diff show small changes scattered over many blocks of different types?** Expect pattern `reserialized`, kind `blocks_modified`. The migration probably loaded messages into application objects and wrote them out again, altering interior whitespace, number formatting or keys, or trimming text. Search for `from_dict`, `to_dict`, `.strip()` and JSON re-encoding. Save the wire JSON, replay it, and stop building messages from domain objects.

**Step 3. Does the header say `foreign_prefix`, kind `unrelated`?** A block belonging to another conversation was replayed. Inspect how session keys were mapped, particularly in a store shared among many conversations. On a short conversation this fault shows up as `multiple` / `system_and_tools_changed`, so check the keying there too before blaming the prompt.

**Step 4. Is there nothing to find?** If the diff shows no change, the digests match and no pattern is reported, yet a block was dropped or a 400 came back, the harness is not at fault. Send the request id to Anthropic.